**Q: My Claude Code slash command expects some input after it, and I'd like people to know what to type. How do I show them?**

Use the `argument-hint` field in the skill's frontmatter, the YAML block at the top of `SKILL.md`. For a user-invoked skill, one that the user runs as a slash command, this field holds hints for the command arguments, and those hints are shown to the user. The example-command skill in the example-plugin of Anthropic's anthropics/claude-plugins-official repository writes it like this:

```yaml
argument-hint: <required-arg> [optional-arg]
```

In that line, angle brackets surround the required argument and square brackets surround the optional one. The example-plugin README uses the same style with `argument-hint: <arg1> [optional-arg]`.